**Q: Our SSH hosts start Claude Code through a corporate launcher set in `processWrapper`. I assume those hosts can skip the preinstall, since the launcher handles startup?**

They can't skip it. With `sshHostProgramsPreinstalled` on in Claude Desktop, hosts with a corporate launcher in `processWrapper` need both preinstalled programs too: the remote server and Claude Code.

One more key matters for these hosts. Set `claudeCodeProcessWrapperEnabled` to `true` in the same machine-level profile or policy that holds `sshHostProgramsPreinstalled`. If you use a bootstrap server or the Enterprise Admin Console, set `claudeCodeProcessWrapperEnabled` to `true` in the bootstrap response or the console as well. Otherwise, new SSH remote sessions can start without the launcher.